Legacy ZDR is the one exception in the zero data retention status of Claude Managed Agents self-hosted sandboxes (beta). The status itself is "Not eligible", and the exception covers only self-hosted Managed Agents under Legacy ZDR. Sessions in Managed Agents are stateful resources, so a session's transcript persists until you delete it. Running tool calls in a sandbox on your own infrastructure does not by itself make a session eligible for ZDR.